**I've done plenty of vector search, and I'm skeptical. Won't a Claude re-ranker just echo the top three hits that the embeddings already found?**

Sometimes it kept the top hits, but it often reached much further down. In the recorded Level 3 run of the Claude Cookbook's "Retrieval augmented generation" guide (July 2024; Claude 3 Haiku generating, Claude 3.5 Sonnet judging), the re-ranker saw summaries of up to 20 candidates, numbered from 0 in vector-search order, and chose the 3 most relevant. For one question with 20 candidates it picked `[1, 19, 10]`, which moved the very last search result into second place. For another it picked `[9, 5, 0]`, ranking the tenth result first and the search's top hit third. A pipeline that simply took the first three results would have missed those deeper documents.